Priya is a front-end developer adding a chat box to a gardening shop's website. Her first sketch shows the page's script sending each customer question straight to Claude, and she wonders whether that matches how such apps are usually built.

A typical chat application built on Claude with AWS Bedrock (Amazon Bedrock) is arranged differently. The customer submits a message through the web interface, and the application's own server receives the request containing that text. It is the server that then makes the request to AWS Bedrock, while the browser talks to the server.

To follow this pattern, Priya redraws her sketch with three parts: the chat interface in the browser, the shop's server in the middle, and AWS Bedrock at the far end. Her page's job is to pass a question such as "When should I plant tulips?" to the server.